**Briefing: The Benchling Connector for Claude**

*What it is.* Benchling is a research and development (R&D) platform, and its connector is an integration that makes Benchling's scientific AI available inside Claude. The connector is listed in the Claude marketplace at claude.com/marketplace/plugins/benchling, under the summary line "Access Benchling's scientific AI for research in Claude."

*How the listing presents Benchling.* The marketplace entry calls Benchling "the leading R&D platform built for AI-first science" and describes its scientific AI as "best-in-class." These phrases are the listing's own characterization of the company and its technology.

*Who it serves.* Three groups are named as the intended users: scientists, informaticians and R&D leaders. According to the listing, the connector gives these people purpose-built research intelligence without requiring them to leave their workflow.

*What a user does with it.* A person working in Claude asks a complex question about their research. The answer that comes back is drawn from that person's own Benchling data, and it is structured and traceable.

*The claim about depth.* The listing also compares the connector with general-purpose assistants. It says that the answers come "with the domain depth that general AI tools can't match." As with the descriptions of Benchling itself, this comparison is an assertion made by the listing.